Before showing any results, the report-builder skill in Anthropic's Small Business plugin has Claude check period boundaries. The skill warns that a partial current month compared against a full prior month "always looks like a collapse." It gives two acceptable fixes: compare like-for-like, or label the partial period explicitly. This is one of several sanity checks that the skill runs after computing every metric named in the report's spec.